The pull request that upgrades a recipe-planning app to the `anthropic` Python SDK 1.x gets held up. A dependency scanner has flagged a package called `httpx2`, and the reviewer suspects a lookalike name published to trick people who meant `httpx`. That trick is called typosquatting, and reviewers and supply-chain scanners commonly raise it for unfamiliar names.

Here the package is legitimate. `httpx2` is the HTTP dependency of `anthropic` 1.x itself. It is the maintained fork of `httpx` by the original author, Pydantic publishes it at `github.com/pydantic/httpx2`, and its version line is 2.x.

A single provenance line in the pull request gives the reviewer what is needed to check it: "`httpx2` is the SDK's own HTTP dependency, the maintained fork of `httpx` by its original author, published by Pydantic (`github.com/pydantic/httpx2`), version line 2.x."